`resp.Usage.CacheReadInputTokens` and its companion `resp.Usage.CacheCreationInputTokens` are the Claude Go SDK fields for verifying prompt cache hits. Both belong to the usage object that comes back on a Claude API message response, so the check happens after the call returns, on the same `resp` that holds the content.

```go
fmt.Println("cache creation:", resp.Usage.CacheCreationInputTokens)
fmt.Println("cache read:", resp.Usage.CacheReadInputTokens)
```